Five business days of customer silence is the default point at which an unanswered inquiry is brought back to the estimator's attention; `MFG_RFQ_STALE_DAYS` or the profile can set a different interval, following `customer-inquiry-intake`. The inquiry returns with its provisional recommendation and its still-open questions so that someone makes a deliberate choice: quote with exclusions, or drop it. An inquiry that was already declined is left out because it has been decided. In the Claude for Manufacturing plugin, the rfq-to-quote skill calls an inquiry surfaced this way stale.